**Prompt caching with and without cache diagnostics**

Prompt caching on the Claude API's `/v1/messages` is fully eligible for HIPAA readiness and for zero data retention (Legacy ZDR and the beta Enterprise Frontier Safeguards ZDR). It holds KV cache representations and cryptographic hashes in memory for the cache time to live (TTL) and promptly deletes them after expiry. Cache diagnostics (`diagnostics`) has a narrower rating: "Yes (qualified)" for ZDR and "No" for HIPAA. It briefly retains a fingerprint of hashes and token-count estimates to compare against the next request. Neither feature stores prompts or Claude's outputs.